**The `{service}-mcp-server` name format**

`{service}-mcp-server` is the naming format that the mcp-builder skill's Node/TypeScript guide requires for Model Context Protocol (MCP) servers, and its quality checklist includes an item confirming that the server name follows it. The name is lowercase with hyphens, and `{service}` describes the service or API being integrated. The guide, published in Anthropic's anthropics/skills repository for projects already on v1 of `@modelcontextprotocol/sdk`, initializes a server this way:

```typescript
const server = new McpServer({
  name: "service-mcp-server",
  version: "1.0.0"
});
```